**Q: Can I still call a given Claude model, and for how long? Where's the official answer?**

Both halves of that are on the Claude Platform "Model deprecations" page: https://platform.claude.com/docs/en/about-claude/model-deprecations. It gives two things for every Claude model. The first is lifecycle status, which tells you whether the model is still supported. The second is the retirement commitment, meaning how long Anthropic commits to keeping the model available.

Claude Sonnet 5 shows what such values look like. Its status is Active (legacy), it was released June 30, 2026, and its retirement is "not sooner than June 30, 2027." So it is still available, although Anthropic suggests considering a migration to Claude Sonnet 5.6, the current Sonnet model.